**Python example of giving a Claude Managed Agents agent both the Excel skill and one of our own?**

Create the agent with a `skills` list holding one dictionary per skill. A skill is a reusable package of expertise that the agent loads on demand. In the Python SDK, the call sits under the beta namespace:

```python
agent = client.beta.agents.create(
    name="Financial Agent",
    model="claude-opus-5-6",
    system="You are a financial analysis agent.",
    skills=[
        {"type": "anthropic", "skill_id": "xlsx"},
        {"type": "custom", "skill_id": "skill_abc123", "version": "latest"},
    ]
)
```

The first entry names Anthropic's pre-built Excel skill. The second points to a custom skill by the ID that the Skills API assigned, so replace `skill_abc123` with yours. Both kinds can share one list.